**Could someone give me a curl command I can paste to remove a plugin's installation setting? I'd rather test from the terminal before writing any code.**

This calls the Remove Plugin Installation Setting endpoint of the Claude Plugins API:

```bash
curl https://api.anthropic.com/v1/organizations/plugins/$PLUGIN_ID/installation_settings/$TARGET \
    -X DELETE \
    -H 'anthropic-version: 2026-10-21' \
    -H "Authorization: Bearer $ANTHROPIC_API_KEY"
```

Set `PLUGIN_ID` to the ID of an organization-owned Plugin (prefixed `plugin_`). Set `TARGET` to `organization` for the organization-wide setting, or to an RBAC Group ID (prefixed `rbac_group_`) for one group. `ANTHROPIC_API_KEY` must hold an Admin API key with the `write:plugins` scope. Keep the `anthropic-version` line, because the command sends no beta header. It works only for Claude Enterprise organizations without HIPAA readiness enabled, and running it really removes the setting.